**Worked example: checking a colleague's summary of the Zoho Mail connector**

A team member drafts a three-line note about the Zoho Mail MCP connector, and a reviewer compares each line with the product's page in the Claude marketplace on claude.com.

*Line 1: "It lets an AI assistant get at Zoho Mail through everyday language."*
This line stands. The marketplace listing says that the Zoho Mail MCP Server, its other name for the connector, lets AI assistants access and manage emails using natural language. The reviewer adds that the page carries an "Add to Claude" option.

*Line 2: "It sends email for users."*
This line is incomplete. The listing does credit the connector with sending and managing emails on behalf of users, but it attaches a condition: the required permissions must be present. The reviewer rewrites the line as "Given the required permissions, it can send and manage emails on a user's behalf."

*Line 3: "It comes with three tools: ZohoMCP_getFeatures, ZohoMCP_getSchema and ZohoMCP_listTools."*
The count is one short. Tools are the named functions that a connector offers to an assistant, and the Zoho Mail listing shows four of them. The draft omitted `ZohoMCP_executeTool`. The corrected list is `ZohoMCP_executeTool`, `ZohoMCP_getFeatures`, `ZohoMCP_getSchema` and `ZohoMCP_listTools`.

After review, the note states that the Zoho Mail connector gives AI assistants natural-language access to email and mailbox data, that sending on someone's behalf depends on the required permissions, and that the connector exposes four tools.